A 3x reduction in incorrect flagging across key categories followed from a partnership with Anthropic and advances to a student-message moderation system that had previously given false alarms. The reduction matters because educators cease to treat a tool as a meaningful signal once it flags too much normal content, which makes precision on both when an issue exists and why it is troubling key for safety. That result and reasoning were given by Chris Rohlfs, Staff Data Scientist at the K-12 platform MagicSchool.